A warehouse shift supervisor is deciding whether to join an Anthropic research study. He is comfortable with Anthropic staff reading his answers, but he wants to know if people outside the company could see them.

They could. The Supplemental Anthropic Interviewer Privacy Policy governs Study Participation Data: a participant's responses plus associated study metadata, account data and participation metadata. This data may be disclosed to the categories of recipients set out in the Anthropic Privacy Policy, under "How We Disclose Personal Data" / "Recipients", so that is where he finds the general list. In particular, Anthropic may share Study Participation Data with select third parties such as external researchers or journalists. The reasons given are to support open research and to inform public understanding of these issues.